**Q: I'm debugging tool selection in my Claude-backed LlamaIndex ReAct agent. Can I see the instructions it's working from, or are they hidden?**

They are visible. Call `get_prompts()` on the agent and print each value's `.template`, as the Claude Cookbook's LlamaIndex ReAct agent tutorial (March 2024) does in Python, where `agent` was created with `ReActAgent.from_tools`:

```python
prompt_dict = agent.get_prompts()
for k, v in prompt_dict.items():
    print(f"Prompt: {k}\n\nValue: {v.template}")
```

In the tutorial's output, the system prompt is listed under the key `agent_worker:system_prompt`. What prints is a template, so you see placeholders instead of your own tools: `{tool_desc}` follows the line that introduces the available tools, and `{tool_names}` appears in the format for the Action line.